**Q: We're on a government Microsoft 365 tenant. Will the OS broker sign-in in Claude Desktop on 3P work for us?**

That depends on which kind of tenant you have. For Microsoft Foundry, LLM gateway, Amazon Bedrock, Workforce Identity, and managed MCP servers, brokered sign-in supports only commercial and Microsoft 365 GCC tenants. GCC High and DoD tenants aren't supported. The reason is the host: for these features, Claude Desktop asks the broker (the operating system's built-in Microsoft Entra sign-in component) to sign in at `login.microsoftonline.com`, whereas GCC High and DoD tenants sign in at `login.microsoftonline.us`.

The local Microsoft 365 connector is an exception. It uses the broker too, but its `azureCloud` setting selects the sign-in host, so this limit doesn't affect it.